**I assumed Brazil was the only South American country with Claude. Does it work in the Spanish-speaking ones too?**

Brazil is supported, but it is one of eleven South American countries where Claude can be accessed. The Spanish-speaking ones are Argentina, Bolivia, Chile, Colombia, Ecuador, Paraguay, Peru and Uruguay. Guyana and Suriname are also supported, which brings the total to eleven with Brazil included. Someone working from Lima, Bogotá, Buenos Aires or Montevideo is therefore in a supported location. The Claude Help Center article "Where can I access Claude?" names each of these countries individually among the places where Claude is available.